**Recognizing a task-notification turn (TypeScript Agent SDK)**

An app may want to handle task-notification turns separately from other turns, and to know what triggered each notification. The TypeScript Agent SDK answers both questions on the `SDKResultMessage`. To identify the turn, test `origin.kind === "task-notification"`. To learn what raised the notification, read `origin.subkind`.

```typescript
function notificationSource(result: SDKResultMessage) {
  const origin = result.origin;
  return origin?.kind === "task-notification" ? origin.subkind : undefined;
}
```